**Q: What exact rules does the ap-processor skill use to catch duplicate bills?**

The ap-processor skill in Anthropic's Small Business plugin runs its duplicate check before coding bills. It flags a likely duplicate when any one of three conditions holds:

1. The vendor and the invoice number are the same. The skill treats this as definite: "This is a duplicate, full stop."
2. The vendor and the total are the same, the invoice dates are within 5 days, and one copy has no invoice number.
3. The same vendor and total were already staged or paid in the ledger in the last 90 days.

A single match is enough, so the three conditions do not need to hold together.